A solutions consultant shows prospects a Zoom chat demo in which someone has to copy a value by hand from one window to another to sign in. She wants the sign-in to finish inside the app.

For the user demo, the Team Chat runbook of the partner-built Zoom plugin (anthropics/knowledge-work-plugins) says to avoid the manual copy/paste flow and to use an in-app user OAuth callback flow with five steps:

1. A UI button triggers the backend to generate the authorize URL with `state`.
2. The browser redirects to the Zoom consent page.
3. The callback validates `state` and exchanges the `code` server-side.
4. The token is stored where the UI expects it: session, database, or local storage for a demo.
5. The user is redirected back to the user demo.

With this flow, a prospect clicks the button, consents at Zoom and lands back on the demo.